**Claude's knowledge stops at a cutoff date. Is pasting fresh articles into the prompt my only option?**

*I run a small sports newsletter and want Claude to mention last night's scores, ideally with sources my readers can check.*

Pasting isn't required. Claude Platform has a web search tool that connects Claude to real-time web content, so it can answer with information newer than its knowledge cutoff. The response carries citations for the sources it drew from the search results, which gives you something to show readers. In the Messages API you list the tool in the request, for example the basic version:

```python
tools=[{"type": "web_search_20250305", "name": "web_search"}]
```

The model has to support the tool; `claude-opus-5-6` and `claude-sonnet-5-6` are two that do.